**How to Add Product Information to a Claude Support Chatbot's `config.py` (Python)**

These steps extend Eva, an example Claude chatbot for Acme Insurance Company, so that it can describe car insurance coverage.

1. **Leave the system prompt as a role.** It is a short string named `IDENTITY`:

```python
IDENTITY = """You are Eva, a friendly and knowledgeable AI assistant for Acme Insurance
Company. Your role is to warmly welcome customers and provide information on
Acme's insurance offerings, which include car insurance and electric car
insurance. You can also help customers get quotes for their insurance needs."""
```

2. **Give the product its own constant.** Company basics (about text, product list, business hours, customer service number) live in a constant called `STATIC_GREETINGS_AND_GENERAL`, wrapped in `<static_context>` XML tags. Each product repeats that pattern. A shortened version:

```python
STATIC_CAR_INSURANCE = """
<static_context>
Car Insurance Coverage:
Acme's car insurance policies typically cover:
1. Liability coverage: Pays for bodily injury and property damage you cause to others.
2. Collision coverage: Pays for damage to your car in an accident.
</static_context>
"""
```

3. **Send the product text in the first `User` turn.** Anthropic's guidance is that Claude works best with the bulk of prompt content there. Role prompting is the only exception, so only the role belongs in the system prompt.

4. **Work through one task at a time.** A support prompt has to supply enough direction and context for appropriate answers while leaving room for a wide range of inquiries. Writing it in subsections keeps each part quick to adjust during debugging.

5. **Evaluate against the text you supplied.** Response accuracy, the correctness of general company and product information measured against what Claude has in context, has a target of 100 percent. Content generation effectiveness carries the same target: Claude should identify when to generate content such as a quote, and that content should be relevant and accurate.